**Q: Why does the alts brief from Claude for Financial Advisors tag numbers with iCapital, Addepar or CAIS? Wouldn't one clean merged list be easier to read in a client meeting?**

A: The labels are required by the alts-brief skill in Anthropic's plugin. When more than one alts platform returns data, the skill tells Claude to label each figure with the platform it came from rather than merge everything into one undifferentiated list, and never to present one platform's figure as though it came from another. It gives two reasons. The advisor needs to know which system to open in order to act on a row, and the platforms are not reconciled to each other, so labeling preserves information that a single pick would lose.